Rafael has installed a set of review agents for his game studio's tools code but keeps forgetting what each one is called. He wonders whether he must memorize names or commands to get the right check.

With the PR Review Toolkit plugin, he does not. Its README says a user simply asks a question matching an agent's focus area, and Claude will automatically trigger the appropriate agent:

```
"Can you check if the tests cover all edge cases?"
→ Triggers pr-test-analyzer

"Review the error handling in the API client"
→ Triggers silent-failure-hunter

"I've added documentation - is it accurate?"
→ Triggers comment-analyzer
```

If an agent does not run, the README suggests being more specific, naming the agent type explicitly, or referencing the concern, such as "test coverage".